Bad actor mode, the asset-ranking batch mode of the breakdown-diagnosis skill in the Claude for Manufacturing plugin, treats reason code coverage as a finding of its own. Each row of its ranking shows an asset's most common reason code. Where stoppages are heavily coded "Other," the ranking by reason is not trustworthy, and the report says so. The skill regards that gap in coding as something worth fixing in itself.